What needs wrapping decides which Claude Code variable to set. If Bash tool calls, hooks or the start commands of stdio MCP servers should run inside a wrapper, the need concerns shell commands Claude runs for the user, and the answer is `CLAUDE_CODE_SHELL_PREFIX`. If company policy says Claude Code's own processes must start through a mandatory launcher, the answer is `CLAUDE_CODE_PROCESS_WRAPPER`, available from Claude Code v2.1.208 and without effect on Windows. A launcher built for one of them won't work as the other.